`"allowed_callers": ["code_execution_20260120"]` is the setting that reserves a Claude API tool for programmatic tool calling, meaning calls made by code in the code execution sandbox. What matters is the missing entry: `"direct"`, the value that lets the model call a tool in its own `tool_use` block, isn't listed.

```json
"allowed_callers": ["code_execution_20260120"]
```

The effect is guidance: the API guides Claude to reach the tool only from within code execution. Dropping the whole property does the opposite, since the default is `"direct"`. A user-defined tool with `strict: true` can't use this setting.